**How do I deploy the pitch-agent template from anthropics/financial-services? Env vars, command?**

Export three environment variables, then run the deploy script from the template's directory, `managed-agent-cookbooks/pitch-agent`:

```bash
export ANTHROPIC_API_KEY=sk-ant-...
export CAPIQ_MCP_URL=... DALOOPA_MCP_URL=...
../../scripts/deploy-managed-agent.sh pitch-agent
```

`ANTHROPIC_API_KEY` holds your API key, and `CAPIQ_MCP_URL` and `DALOOPA_MCP_URL` hold the URLs for the CapIQ and Daloopa MCPs that supply the agent's data. The script uploads skills, creates the leaf workers and calls `POST /v1/agents` with the resolved config. For the steering events that the Pitch Agent managed-agent template takes, look in the `steering-examples.json` file that ships with it.